**Before I hand an agent session to a colleague, what has to be true for our MCP tunnel to be selectable in it? This is on Claude Platform.**

Two things, and both are required. The session has to be open in the workspace where the tunnel was created, because the agent's MCP server picker ignores tunnels from other workspaces. The tunnel also needs at least one active certificate. A tunnel without one stays hidden until you register a CA certificate for it.

So when your colleague sees an empty spot where the tunnel should be, ask which workspace their session is in, and then look at whether the tunnel has an active certificate. MCP tunnels on Claude Platform are in research preview.